Working on a Windows laptop, a developer at a manufacturing firm organizes machine maintenance guides for Claude. Her Agent Skill's main file, `SKILL.md`, points to `reference\index.md`. That file points to another list, which finally points to the pump guide.

Two authoring rules apply. File references in a Skill should be one level deep, so she links the guides from `SKILL.md` itself and removes the chain. Paths should also use forward slashes throughout, with no Windows-style backslashes. Claude navigates the Skill directory like a filesystem, so the paths matter.

```markdown
For pump maintenance, see reference/pumps.md.
For conveyor maintenance, see reference/conveyors.md.
```

She then tests with real requests to verify that Claude can find its way through the directory and reach each guide.